**`.add_beta()` plus `.context_management()`: the compaction pair in Rust**

`.add_beta("compact-2026-01-12")` and `.context_management(...)` work as a pair on the beta `MessageCreateParams` in the Claude API Rust SDK. The first supplies the beta header for compaction. The second supplies the compaction edit, a `BetaCompact20260112Edit` added to a `BetaContextManagementConfig`. Neither should be left out, and calling `.context_management()` does not add the header on its own.

```rust
let params = params
    .add_beta("compact-2026-01-12")
    .context_management(BetaContextManagementConfig::new().add_edit(BetaCompact20260112Edit::new()));
```

These types come from `anthropic::types::beta::messages`.